Drawing 50,000 cells at random with `np.random.choice(adata.n_obs, 50000, replace=False)` gives a sample for initial exploration when a dataset exceeds system RAM. Keeping only highly variable genes, through `adata[:, adata.var['highly_variable']].copy()`, shrinks the other dimension. The troubleshooting guide of the scvi-tools skill in Anthropic's bio-research plugin offers both for memory errors with large datasets, along with reading the file in AnnData's backed mode:

```python
adata = sc.read_h5ad("large_data.h5ad", backed='r')
```